**Mixing mandatory and optional fields in one MCP form**

Volunteers for a community running club sign up through an assistant, and Amara, who wrote the club's server, needs each person's name and email. Age is nice to have, but she doesn't want to insist on it.

A single form-mode `elicitation/create` request handles this in the Model Context Protocol (MCP), specification 2026-07-28. Form mode lets a server collect non-sensitive information through a form in the client, and one form can hold several fields:

```json
{
  "mode": "form",
  "message": "Please provide your contact information",
  "requestedSchema": {
    "type": "object",
    "properties": {
      "name": {
        "type": "string",
        "description": "Your full name"
      },
      "email": {
        "type": "string",
        "format": "email",
        "description": "Your email address"
      },
      "age": {
        "type": "number",
        "minimum": 18,
        "description": "Your age"
      }
    },
    "required": ["name", "email"]
  }
}
```

Only `name` and `email` appear in `required`, so `age` is optional. The `age` field also declares a `minimum` of 18, and `email` uses the `"email"` format.